Exit code `0` from a Claude Code plugin validation run tells a CI job that the manifest loads. It doesn't always mean the run was free of warnings, since the verdict line may read `Validation passed with warnings` as well as `Validation passed`; only under `--strict` does `0` rule warnings out. The command behind this is `claude plugin validate`, whose output names the validated file, lists errors and warnings with their paths, and gives the verdict that determines the exit code.